**Design note: adopting axt-verify instead of writing a verifier**

*Context.* Our organization has Access Transparency enabled on Claude Platform, so Anthropic maintains a transparency log of our events. The log is in beta and is served by the Compliance API as signed checkpoints and Merkle proofs. We need something to verify it.

*Options.* A custom implementation would be built on a tlog-tiles library with support for ECDSA note keys. The alternative is Anthropic's open-source `axt-verify`, a single Go binary that we host ourselves. It needs Go 1.27 or newer to install:

```bash
go install github.com/anthropics/axt-verify/cmd/axt-verify@latest
```

*Decision.* We use `axt-verify`, since its `run` command already does the sequence we would write. It validates the latest checkpoint's signature and origin, proves append-only growth from the last saved checkpoint, reads our events from the Activity Feed, and checks inclusion proofs against rebuilt leaves (log entries). Previously verified events that it reads again are compared with its records. The checkpoint and progress go to the `--state` file, so that file must persist between runs.

*Output.* We collect `--json` output, one object per line. It holds the origin, the verified tree size and root hash, the starting tree size of the append-only check, and event counts for verified, pending, not logged and failed.

*Failures it detects at checkpoint level.* Exit status `1` results from a wrong origin, a missing valid signature from any key built into the release, or a malformed signed note such as one whose root hash is not 32 bytes. It also results from a log that became smaller, one that cannot prove it extends our saved checkpoint, or two signed root hashes for a single tree size. Checkpoint files are checked too: `--from` requires a signature valid under the built-in ECDSA key, and both `--from` and `--from-trusted` require our origin.